A graduate student in finance, Tomás, added a plugin to Claude Code so that it could backtest his Python strategies. He then wondered whether that was all the setup he needed, and whether his Linux laptop would be a problem.

The plugin was Thuztra, and by itself it is not enough. Its Claude marketplace listing describes it as "Skill only": it teaches Claude Code how to work with the Thuztra desktop app, but the app is a separate piece of software. The workflow, which covers data checks, look-ahead scans, backtests and reading the curve-fit verdict, depends on that app. Tomás therefore has to have the Thuztra desktop app on his machine alongside the plugin. His operating system is covered, since the app runs on Mac, Windows or Linux.